A method's doc comment in a Claude API SDK names the class or constant for each error code that the method can return. The classes don't necessarily share a namespace. Java's spend-cap class is `com.anthropic.models.EnforcedSpendLimitReachedException`, for instance, but the class for a different code might live elsewhere. Searching the SDK's source for the class name locates it. All codes are listed together under `ErrorDetails` in the API reference.